**Q: Our forward proxy wants a username and password. Can I embed them in the `HTTPS_PROXY` URL for our Claude Enterprise MCP tunnel's Helm install?**

Don't put them there. The address that you set in `values.yaml` is stored in the pod spec and also in the Helm history, so any credentials inside the URL would be saved in both places.

When the forward proxy demands credentials, the preferred approach is a rule on that proxy that lets the tunnel stack pass without them. The `HTTPS_PROXY` value for the setup component and the tunnel client can then be a plain address with a host and port, such as `http://proxy.example.corp:3128`.